**Fixing Claude Tag's "already connected to a different organization" error**

Claude Tag's setup page rejects a pairing code when the Slack workspace is already connected to a different organization. To pair it with yours:

1. Find the Claude organization that holds the pairing, checking any others your company has.
2. Have an Owner in that organization disconnect the workspace under **Connected workspaces** on their **Slack** page.
3. Send `@Claude connect` again for a fresh code and redeem it.

**Warning:** Disconnecting deletes the workspace's Claude data, including its memory, channel configurations, sessions, and the routines set up in its channels. The deletion can't be undone.